The CLAUDE.md of the Sentry autofix quickstart (anthropics/claude-quickstarts) requires a person's approval before the host turns off a LaunchDarkly feature flag at the agent's request. Its reasoning is that anyone who can trigger an error can start a Managed Agents session, so an unapproved flag flip would let an outsider switch off a feature by sending bad requests. It draws the contrast directly: "A pull request has a reviewer in front of it. A flag change does not unless you put one there."